**A worker key that we shut off before our rollback shows up as usable again on self-hosted Claude Managed Agents. How do I disable it for good this time?**

A database restore reactivates any environment key that was revoked after the backup, so the revocation has to be repeated. Use `cma-server-admin revoke-key` against the restored server, with the environment's ID in `-env` and the key's `etok_` ID in `-key-id`:

```bash
echo "$ANTHROPIC_API_KEY" | ./cma-server-admin revoke-key \
  -base-url http://127.0.0.1:8400 -env env_01595EKxaaTTGwwY3kyXdtbs \
  -key-id etok_01AbCdEfGhIjKlMnOpQrStUv -key-file -
```

Swap in your own IDs. Run the command once for each key that you had revoked since the backup, in every environment.